**Briefing: Where AI Models Appear in the Ankra Plugin for Claude**

Ankra, a Kubernetes plugin in the Claude marketplace, touches AI models in four separate places. They have similar names and different roles.

**Ankra AI.** This is a model service operated by Ankra AB through OpenRouter and Groq. The plugin's marketplace listing states that some of its tools pass work to this service, and that the README identifies those tools.

**Ankra's AI agents.** The `ankra-ai-agents` skill is used to run these agents and govern them. Part of that is selecting the model provider and catalogue. The options named are Ankra, Anthropic, OpenRouter and an OpenAI-compatible endpoint, with LiteLLM and vLLM given as examples of such an endpoint.

**Ankra's AI Gateway.** Configuration of the gateway belongs to the `ankra-ai-gateway` skill, which works across five services: Slack, Microsoft Teams, GitHub, GitLab and Bitbucket. Safety modes, called Ask and Agent, are set for each connection. The skill also covers the AI code review on every pull request, which has rules per repository.

**An application's own LLM gateway.** The `ankra-app-integrations` skill links an application to services and secrets already present in an Ankra organisation. An LLM gateway such as LiteLLM or vLLM is one kind of service it handles, alongside a container registry such as Harbor, a database or an object store.

The word "gateway" therefore has two meanings in this plugin. Ankra's AI Gateway is configured across chat and code-hosting services, whereas an LLM gateway like LiteLLM is an existing service that an application gets connected to.